**Three Claude models in one route. Do all of them need identical `system` and `tools` to keep thinking blocks valid?**

Not necessarily all three; the rule works pair by pair. Wherever one model runs the Claude API's prefix check on another's `thinking` blocks, meaning it verifies that the conversation before each block is unchanged, those two must receive the same `system` and the same `tools`. Claude Sonnet 5.5 and Claude Opus 5.5 are such a pair: Opus 5.5 reads and checks Sonnet 5.5's blocks.

Any other model in the route may keep its own prompt and tool list, provided they stay unchanged across that model's turns. Go through each pair your router can produce, find the ones where a check happens, and unify `system` and `tools` for those.